During her first on-call week, Hana needs the restart procedure for a queue worker. She is sure somebody wrote it down, yet she ends up messaging three colleagues before one of them remembers the page. Her manager wants the team's internal Q&A agent to check written documentation before anything else.

For an "Ask the Company" agent built in Claude Cowork, an agent that answers engineers' questions across company systems, Confluence fills that role. With access to it, Claude searches the wiki and runbooks for the documented answer first. To set this up, the manager adds the Atlassian connector, because Confluence access comes through it; that one connector covers both Jira and Confluence. A connector is how Claude gets to work directly with a tool, and the manager controls the permissions and access it has.